`SameSite=None` and `Secure=true` are the two cookie settings that Zoom's embedded browser requires, according to the zoom-apps-sdk skill in the partner-built Zoom plugin. The embedded browser is where Zoom Apps, web apps that run inside the Zoom client, are loaded. The skill warns that when cookies lack these settings, the app's sessions break silently.